**`client.beta.organization.retrieve()` in the Anthropic TypeScript SDK**

`client.beta.organization.retrieve()` is a beta method that sends GET /v1/organizations/me and returns a `BetaOrganization`. Its signature is empty: it takes neither an organization ID nor a request parameters object. That sets it apart from `retrieve` methods such as `client.beta.organization.apiKeys.retrieve(apiKeyID)`, which need the ID of the resource being fetched.

```ts
client.beta.organization.retrieve() // -> BetaOrganization
```